The HTTP+SSE transport of the Model Context Protocol (MCP) was described as "deprecated" in the Streamable HTTP backwards-compatibility guidance when SEP-2596 was written (created 2026-04-17), and no removal date was stated for it. At the same time, the `includeContext` values `"thisServer"` and `"allServers"` of `sampling/createMessage` were labeled "soft-deprecated", with a note that they "may be removed in future spec releases." SEP-2596 cited both as retirements that had been signaled ad hoc.